**Which bucket is in use during a replacement**

The bucket configured for a region and the bucket that the region actually applies can differ. If you replace a customer-owned Cloud Storage bucket for Claude on Google Cloud's Agent Platform and the new one is still `pending` verification or has `failed`, the previous bucket is the one reported as applied. The beta data controls endpoint of the Claude API shows it, by `bucket_name` and `project_number`, in the `effective_bucket` field found on every storage region status. A `null` there means that no bucket is applied.